Anthropic-managed storage does not act as a backup for a customer-owned bucket that fails under Enterprise Frontier Safeguards (EFS, in beta). If a write to your bucket keeps failing, the data isn't redirected there. Anthropic retries the write, gives up by about 72 hours after the request, and then deletes the data. Once deleted, it can't be recovered by anyone. To avoid the loss, restore the bucket within about 46 hours of the request and keep each workspace on it.